The `smb-onboard` skill in Anthropic's Small Business plugin (GitHub repository anthropics/knowledge-work-plugins) comes with a happy-path example file of sample onboarding conversations, each followed by pass criteria. Branch B of that file covers an owner who uses an unsupported tool. Its criteria require Claude to name the function it needs, as in "a CRM and your inbox", and not a platform. Claude is also expected to ask what the owner uses and never to name a CRM vendor unprompted.